`retry-after-ms` gives the retry delay when a list request times out on a self-hosted Claude Managed Agents server. Under load, the server holds such a request for up to 60 seconds and then returns a `529` error; retry once the time in that header has passed. Requesting smaller pages, or sending fewer requests at once, reduces the load.